**`HookMatcher` with `ClaudeSDKClient` in Python**

`HookMatcher` pairs a filter pattern with callback functions in the Python Claude Agent SDK. It goes in a list under an event name in the `hooks` dictionary of `ClaudeAgentOptions`. `ClaudeSDKClient` takes those options, `client.query()` sends the prompt, and `client.receive_response()` yields the messages. This snippet assumes that `my_callback` is already defined and that the code runs inside an async function:

```python
options = ClaudeAgentOptions(
    hooks={"PreToolUse": [HookMatcher(matcher="Bash", hooks=[my_callback])]}
)

async with ClaudeSDKClient(options=options) as client:
    await client.query("Your prompt")
    async for message in client.receive_response():
        print(message)
```